While debugging a tabletop campaign notes assistant, a developer sees this after a very long session and wonders which numbers describe what:

```json
"usage": {
  "input_tokens": 23000,
  "output_tokens": 1000,
  "iterations": [
    {"type": "compaction", "input_tokens": 180000, "output_tokens": 3500},
    {"type": "message", "input_tokens": 23000, "output_tokens": 1000}
  ]
}
```

This is threshold compaction (beta, header `compact-2026-01-12`) on the Claude Messages API, which summarizes older context at a token trigger. The first iteration is the summarizing step, with 180,000 tokens in and 3,500 out. The second is the actual reply.

The top-level fields sum only non-compaction iterations. Just one exists here, so they equal the `message` entry exactly. The final iteration's counts reflect the effective context size after compaction: 23,000 input tokens. The billed totals come from adding both entries, giving 203,000 input and 4,500 output tokens.